Given the right flags, `ant beta:sessions:events list` prints a Claude Managed Agents conversation as plain text. Run this `ant` CLI command once the agent has replied:

```bash
ant beta:sessions:events list \
  --session-id session_01JZCh78XvmxJjiXVy3oSi7K \
  --type user.message \
  --type agent.message \
  --transform 'content.0.text' \
  --raw-output \
  --format auto
```

`--type` is repeated, once per event type to list. `--transform 'content.0.text'` selects the text in the first block of every message, and `--raw-output` drops the quotes around it. `--format auto` keeps the terminal's interactive explorer from opening.